**Decision tree, progressive disclosure, good/bad examples**

A skill, meaning custom instructions for Claude, can send each type of task to the right workflow through a clear decision tree. Its main file can stay lean by pointing to detailed implementation files only when they are needed, an approach called progressive disclosure. Concrete good and bad examples can show exactly how to implement something complex, like tracked changes. According to Anthropic's article "How to create Skills" (November 19, 2025), the example that combines these three qualities, and is strong for that reason, is the DOCX skill.